After prototyping a grant-writing helper on the Claude API, a small team plans to move it to Google Cloud or Microsoft Foundry. Their helper has the API summarize early drafts and keeps Claude's recent reasoning, and they worry the move forces a model change.

That behavior is compaction with preserved thinking, a beta feature of the Messages API in which thinking blocks in turns kept after an API-written summary can remain valid. Claude Models on Google Cloud (Google managed) and Microsoft Foundry (hosted on Anthropic) support it on the same nine models as the Claude API: Claude Fable 5.2, Mythos 5.2, Fable 5.1, Mythos 5.1, Opus 5.6, Opus 5.5, Sonnet 5.6, Sonnet 5.5, and Haiku 5.5.

Either destination keeps their model, with the `compact-2026-09-04` beta header still required. Foundry hosted on Azure is different and lists four models.